When two consecutive Claude API requests should share a cached prompt prefix but the second one misses, the developer needs to learn what differed. It could be the model, the system prompt, the tools, or the message history. The API can pinpoint the divergence itself if it is handed the previous response's `id` to compare against. This capability is called cache diagnostics, and it replaces trial and error with a direct pointer to the cause.